**I mapped the role to the agent's user. Does it have to be assigned anywhere else?**

*Keycloak realm for self-hosted Claude Managed Agents, MCP server with a read scope and a write scope.*

Yes, in a second place. Each MCP server scope has one realm role, so you have two roles, and each is assigned twice:

1. On the client scope's **Scope** tab. Forget this and the scope has no role, which means that every agent gets it.
2. On the **Role mapping** tab of a user, and only when that agent has the scope.

A read-only agent's user therefore carries the read role and never the write role. You'll also see a `default-roles-` role that Keycloak added to the user, and it can stay.